**Users often ask for a follow-up tweak after the agent delivers a report. Must I spin up a fresh session and re-explain everything?**

You can stay in the session you have. In Claude Managed Agents (beta), an outcome (a rubric-graded task started with `user.define_outcome`) ends with a terminal result: `satisfied`, `max_iterations_reached`, `failed` or `interrupted`. The session is reusable after any of them.

From there you have two options. Continue conversationally with a `user.message`, which suits a question about the report. Or send another `user.define_outcome` when the follow-up is a deliverable that deserves its own rubric, such as a slide summary of the findings. The session retains its history across chained outcomes, so the earlier work is still part of it. Only one outcome runs at a time.